Comprehension scaffolds waste instructional time when the student's actual gap is in decoding, and telling a decoding gap from a comprehension gap changes the whole approach to scaffolding. A default tiered plan is only a best guess, so the difference is considered too consequential to leave unconfirmed when data may be available. For that reason, the ELA reference of Anthropic's `k12-lesson-differentiation` skill makes the K–5 follow-up non-optional: Claude asks the teacher for oral reading fluency (ORF) scores, running records or phonics screener results, in what the reference ranks as ELA's highest-stakes formative assessment follow-up.